**When a new model launches, can't I just look at its published scores to see if it's better for my research?**

Public scores say little about your own work, and new models come out often. For those reasons the Claude Academy course AI Fluency for Scientists (beta) has you build a personal five-task benchmark. Its final section, Set benchmarks for the progress that matters to you, gives a repeatable way to measure whether AI is improving at the tasks you care about and to decide in advance what you will do when it does. With that benchmark ready, you can tell within minutes whether a new model is better at your work.